**Is it safe to wipe the saved tunnel domain from the Kubernetes Secret now and finish the Helm fix after lunch?**

No. On a Helm install of a Claude Enterprise MCP tunnel with a server certificate that setup issues, new pods can't start between the removal of the stored domain and a passing setup run. Prepare the command that reruns setup first (`helm upgrade` with `--set setup.force=true`, unless you use Argo CD). Then remove the domain:

```bash
kubectl -n mcp-tunnel patch secret mcp-tunnel -p '{"data":{"tunnel-domain":null}}'
```

Run the prepared command immediately afterward. With Argo CD, start a full sync with no `setup.force` instead. If your install has another name, use it in place of `mcp-tunnel`. Research preview tunnels in claude.ai need release 3.0.0 or later.